A Go developer is building a terminal client that streams long study guides, reading the server-sent events directly. After adding support for continuing paused replies, he has two questions: which blocks are safe to store, and which text has the user seen before?

Resumable Messages, a Claude API beta, answers each with one field on a stream event.

`incomplete` appears on `content_block_stop`. It is `true` when the block is incomplete, and the client leaves that block out of `content`:

```sse
event: content_block_stop
data: {"type": "content_block_stop", "index": 1, "incomplete": true}
```

`replayed` appears on `content_block_delta`. It is `true` when the paused response already returned that output:

```sse
event: content_block_delta
data: {"type": "content_block_delta", "index": 0, "replayed": true, "delta": {"type": "text_delta", "text": "An ind"}}
```

His storage layer reads the first field, and his screen renderer reads the second.